**The service I want Claude Tag sessions to call uses HTTP Basic auth with a blank password. Will a Bundle credential allow that?**

It will. Create the credential through the Claude API's beta Create Bundle Credential endpoint with `auth.type` set to `"basic"`. The `password` may be an empty string and can be as long as 8,192 bytes. The `username` cannot be empty; it takes 1 to 512 bytes.

```json
{
  "auth": {"type": "basic", "username": "my-api-user", "password": ""}
}
```

Claude Tag sends the pair by HTTP Basic authentication. Both values count as secret, so responses omit the username along with the password and show only `type: "basic"` under `auth`.